Cursor, the AI-native coding platform, grew from 15 people in a room to 700 over two years, according to Anthropic's Problem Solvers page. The same page states that Cursor serves over 60% of Fortune 500 companies and has worked with Anthropic for most of that two-year run, with the two companies growing alongside each other.